**Q: I'm new to Zoom's Rivet package, and a teammate told me it has named shortcuts for things like slash commands and button clicks. Did I understand that correctly?**

You did. `@zoom/rivet`, Zoom's Rivet JavaScript package, offers event shortcuts alongside its general event subscription pattern, which is:

```js
client.webEventConsumer.event(eventName, handler)
```

The Rivet Reference Map, part of the rivet-sdk skill in the partner-built Zoom plugin for Claude (repository anthropics/knowledge-work-plugins), gives three shortcut names: `onSlashCommand`, `onButtonClick` and `onChannelMessagePosted`. The map labels these as examples, so they should not be read as a complete list of the shortcuts. It gives only their names; the canonical TypeDoc reference for the package is at https://zoom.github.io/rivet-javascript/modules.html.